A cloud architect at an asset manager has been asked whether a new AI model can run on the infrastructure that the firm already uses. A colleague in purchasing has a related question: can it be bought through a cloud provider's store?

For Anthropic's Claude, both questions have short answers. Claude runs on AWS, Google Cloud, and Azure, so a firm on any of those three clouds has a deployment option. Anthropic presents this to customers of Claude for Financial Services, its offering for banks, insurers, asset and wealth managers, and fintech firms, as flexible deployment.

As for purchasing, Claude can be bought through AWS Marketplace. The architect can therefore plan around the firm's existing provider among the three, and the purchasing colleague can look to AWS Marketplace as a buying channel.